A developer at an event-ticketing company wraps every scheduled job in the same handler: on failure, retry and move on. That handler misreads `axt-verify`, Anthropic's verifier for the Access Transparency transparency log (beta).

Exit status `0` means nothing failed. Not-logged events (served without an index) are only reported, and so are pending events (not yet covered by a checkpoint) in `run`.

Exit status `1` means a verification failure, which is a security finding and not a transient error. Keep the state file and the output, and report it to the company's Anthropic account representative or to Anthropic support.

One cause should be ruled out first. If every new event fails because its inclusion proof does not reproduce the signed root hash, the installed release may not rebuild the log's newest leaf version, the format of its entries. `axt-verify version` prints the release, and leaf version `0x02` needs `v0.2.0` or later.